# How to let a Claude Managed Agents agent start workflow runs

A workflow run in Claude Managed Agents follows a plan, which is a program that the agent writes. The steps below configure the multiagent workflows setting (`BetaManagedAgentsMultiagentWorkflowsParams`) in the beta Agents API.

1. **Turn workflows on.** Set `type` to `"enabled"` so that the agent can start workflow runs. The other value, `"disabled"`, means it cannot start them.
2. **Choose the saved agents that plans may use.** These are called predefined agents, and they go in the optional `predefined_agents` array, which holds at most 20. Leaving the field at its default of null gives a plan no predefined agents, and so does an empty list.
3. **Decide about inline agents.** An inline agent is defined by the plan itself and is not saved. The optional `inline_agents` field controls whether a plan can define them, and it defaults to enabled. If you disable it, `predefined_agents` must name at least one agent.

This setting enables workflows, keeps inline agents at their default and lists one saved agent by ID string. Replace the placeholder with a real agent ID.

```json
{
  "type": "enabled",
  "predefined_agents": ["<agent_id>"]
}
```

4. **Read the resolved form.** In the `BetaManagedAgentsMultiagentWorkflowsEnabled` object, `predefined_agents` is an array of `BetaManagedAgentsAgentReference` objects. Each is resolved to a specific version and carries `type: "agent"`, an `id` string and a `version` number in int32 format. The version shown here is only an illustration.

```json
{"type": "agent", "id": "<agent_id>", "version": 1}
```